**How to prepare for Part 1 of the product-legal cold-start interview**

The `cold-start-interview` skill sets up the product-legal plugin from Anthropic's anthropics/claude-for-legal repository. It is started with this command:

```
/product-legal:cold-start-interview
```

Part 1, titled "The company," is planned for 3-4 minutes. The following steps cover its factual questions.

1. **Prepare a description of the business.** Part 1 begins by asking what the company does. The skill calls this the single most important context, because the playbooks of a SaaS vendor, a hardware distributor and a services firm are completely different. You can paste a link to the company website, its "about" page, its Wikipedia article or its latest 10-K for Claude to extract from. A single sentence also works if it says what the company sells, to whom, and how (direct sales, channel, marketplace or subscription).

2. **Collect the regulatory basics.** Expect questions on what the company makes, who uses it, and whether it is consumer, B2B or both. Claude also asks which regulated-industry regimes apply, which regulators you are on a first-name basis with, and whether any consent decrees or investigations are active. For an international product, name the countries that matter most for legal calibration.

3. **State the company's stage.** The choices are pre-seed, Series A-D, pre-IPO, post-IPO / public, PE-owned or other. Note any investor-driven risk overlays that affect how you calibrate risk, such as board reporting, D&O (directors and officers) constraints or public-company disclosure gating.

4. **Sketch the jurisdiction footprint.** A rough answer is fine. Say where users are (US-only, US + EU, global), where employees and data centers are, and which markets drive a disproportionate share of risk calibration. Heavy EU exposure, a specific state regime you watch, and a local regulator you are in dialogue with are the skill's examples.